The design-feedback skill is one of six specialized skills in the Canva plugin for Claude. It gives structured feedback on a Canva design, covering two subjects: visual hierarchy and accessibility. A user requests it in plain language once the plugin is installed and connected to the Canva MCP server. The plugin's marketplace listing suggests the prompt "Give me feedback on this design's visual hierarchy".